By default, when an agent in a self-hosted Claude Managed Agents sandbox removes a memory file, the store loses that memory only after a subsequent sync finds the file still gone; this is the `"enabled"` mode, `environments.MemorySyncDeletionsEnabled` in Go. To stop the worker from ever deleting stored memories while uploads and downloads carry on normally, choose `"disabled"`, or `environments.MemorySyncDeletionsDisabled` in Go. Either value goes in the `EnvironmentWorker` option called `memory_sync_deletions` in Python, `memorySyncDeletions` in TypeScript, and `MemorySyncDeletions` in Go. The feature is in beta.